An on-call engineer, Hanna, investigates production errors by copying details out of her team's monitoring platform and pasting them into Claude Code. She wants to know whether Claude Code can link up with outside systems instead of relying on her clipboard, and whether it also fits the team's build pipeline and repository.

Claude Code can integrate with all three kinds of system: CI/CD, version control and observability platforms. For CI/CD it integrates with GitHub Actions, and for version control it supports git operations. For other systems, Claude Code can connect to various platforms via MCP servers, which act as the link between Claude Code and an outside platform. An MCP server is therefore the route for Hanna to look into for her monitoring platform, in place of pasting details by hand.